# Design note: an organization inventory tool on the Anthropic TypeScript SDK

The tool shows four collections from the beta namespace `client.beta.organization`: connector request blocks, telemetry destinations, webhook endpoints and project tag keys. Every collection has a `list({ ...params })` method that needs no ID and sends a GET.

| Resource | List path | List type |
|---|---|---|
| `connectorRequestBlocks` | /v1/organizations/connector_request_blocks | `BetaConnectorRequestBlocksPageCursor` |
| `telemetryDestinations` | /v1/organizations/telemetry_destinations | `BetaTelemetryDestinationsPageCursor` |
| `webhooks` | /v1/organizations/webhooks | `BetaOrganizationWebhookEndpointsPage` |
| `apps.projectTagKeys` | /v1/organizations/apps/project_tag_keys | `BetaProjectTagKeysPageCursor` |

Three of the type names end in `PageCursor`, and the webhook one ends in `Page`. The tool therefore spells out each type instead of deriving it from a naming pattern.

**Detail views.** Opening a block calls `connectorRequestBlocks.retrieve(directoryConnectorID, { ...params })`, which is GET /v1/organizations/connector_request_blocks/{directory_connector_id} and returns `BetaConnectorRequestBlock`. Opening a tag key calls `apps.projectTagKeys.retrieve(projectTagKeyID, { ...params })`, which is GET /v1/organizations/apps/project_tag_keys/{project_tag_key_id} and returns `BetaProjectTagKey`.

**The "new" button.** Only two of the four resources have a `create({ ...params })` method, and in both cases it is a POST to the collection path shown in the table. For a telemetry destination, `telemetryDestinations.create` returns `BetaTelemetryDestination`. For a webhook endpoint, `webhooks.create` returns `BetaNewOrganizationWebhookEndpoint`. The button is left off the project tag key view, since `apps.projectTagKeys` itself has only `retrieve` and `list`. Blocks also lack `create`, and their write method is `set`, which takes a directory connector ID.